# Memo to a new teammate: three ways our agent grows

You asked why our documentation agent in Claude Managed Agents has so many optional fields set. They answer three separate needs, and each is passed to `agents.create()`.

**It needs to know how to work.** The `system` prompt defines the agent's behavior and may run to 100K characters. Our house conventions live in `skills`, an array of up to 500 entries that adds customized best-practices context with progressive disclosure.

**It needs to act on things.** The `tools` array has room for 256 entries, shared among three kinds. The pre-built Claude Agent tools arrive through `agent_toolset_20260401`. MCP tools use the type `mcp_toolset`. Custom client-side tools are the third kind. The connections to standardized third-party capabilities, GitHub and Asana being typical, are declared separately in `mcp_servers`. That array stops at 20, and no two servers may share a name, so pick a distinct one when you add a connection.

**It needs help from other agents.** The `multiagent` object lists whom it may delegate to:

```
{type: "multiagent_20261001", subagents: {type: "enabled", predefined_agents: [...]}, workflows: {type: "enabled"}}
```

`predefined_agents` holds the roster. Two details about `workflows` catch people out. Dynamic workflows are active unless you disable them, so switching them off takes a deliberate change. Runs also call for an added line in the system prompt, which means an edit here should send you back to review `system`.

When you propose a change, say which of the three needs it serves and how much of the 500, 256 or 20 allowance is left.